**Project plan: sequencing a preserved-thinking migration**

Suppose a research agent built on the Claude API is moving to Claude Mythos 5.2. On this model, replayed `thinking` blocks survive only when the `system` prompt, the `tools` and the earlier messages arrive unchanged. The work falls into five stages, and their order matters.

**Stage 1: write down the assumptions.** State the scope, the traffic classes, the platform and model, the enforcement status of the check, and the quality bar.

**Stage 2: take a baseline.** Replay a slice of captured conversations. Record what share of them break (lose thinking to an edit), how the first-break turns are distributed, and how well the slice covers replayed thinking.

**Stage 3: profile the causes.** Give every cause a row with its `pattern`, its site in the code, a yes or no for "deliberate", and the turns of reasoning it costs. Sort the rows by reasoning lost.

**Stage 4: fix one cause per diff.** Compare break share and first-break turn before and after each diff, and attach an eval score if an eval exists. A diff that affects model behavior and has no eval still needs one, unless it is a safety fix.

**Stage 5: ship the production setting.** The final diff touches only `prefix_mismatch_behavior`. Choose `"error"`, which fails the request, or `"drop_block"`, a stopgap that drops the invalid reasoning and keeps serving. Write the value explicitly under the header that enables the field. This stage waits for two things: explicit approval, and a slice that shows zero new drops for each fixed cause. A cause that is measured but still unfixed rules out `"error"` in production.